**Q: Chatting with Claude helps, but I'm stuck at the keyboard the entire time. Can a scientist learn to hand off more than one step?**

Yes, and "Learn to work agentically" in the Claude Academy course AI Fluency for Scientists (beta) addresses this limit. In a chat you direct every step, so the AI saves you time only while you are there. Working agentically means handing over a whole workflow, and the course shows how to do that and how to know whether you can trust the result. You finish with a tested skill that does part of your work the way you would, and an agent that reports on your field every week.